December is crowded for Priya, a senior advisor to multigenerational families. One family's annual review is next week, and she has not yet read through their estate paperwork. Another household is waiting on a year-end look at its taxes.

The Financial Advisors plugin, listed on the Claude marketplace, has a brief for each need. Estate Brief condenses a family's estate documents ahead of a review. The listing's example prompt, which uses a sample client name, reads: "Summarize the Johnson family's estate documents before their annual review".

Tax Brief serves the second household. Its example, also with a sample name, is "Put together a year-end tax brief for the Martin household".

Priya would make two requests to Financial Advisors modeled on these prompts, naming the first family for the estate summary and the second household for the year-end tax brief.